**Trimming the strings extracted from Claude's XML tags**

Text pulled from between XML tags in a Claude reply can be left untouched or passed through Python's `.strip()` one match at a time. In the Claude Cookbook's JSON mode recipe of March 3, 2024, the untouched form is what a caller gets by default. Trimming is switched on through the optional `strip` argument of the helper `extract_between_tags`, declared as `strip: bool = False`.

```python
import re

def extract_between_tags(tag: str, string: str, strip: bool = False) -> list[str]:
    ext_list = re.findall(f"<{tag}>(.+?)</{tag}>", string, re.DOTALL)
    if strip:
        ext_list = [e.strip() for e in ext_list]
    return ext_list

# message holds the text of Claude's reply
trimmed = extract_between_tags("athlete_name", message, strip=True)
```